The ephemeral tool workflow in Model Context Protocol (MCP) proposal SEP-2322, Multi Round-Trip Requests (created 2026-02-03), covers tools that accumulate no state on the server. It has four steps:

1. The client sends a tool call.
2. The server returns a single response marking the request incomplete. It may include input requests and request state, and it terminates the original request.
3. The client sends a new, completely independent tool call containing the input responses and the request state.
4. The server returns the final tool call result.